**Claude apps gateway: `501` from token counting**

On a Claude apps gateway, Anthropic's self-hosted gateway, a `501` response from token counting can cause Claude Code to send a billed model request in order to obtain the token count. Claude Code sends that billed request in two kinds of session:

- Sessions signed in through `/login`
- Claude Desktop sessions, when the gateway policy has `code` settings

This differs from the general rule for LLM gateways without token-counting endpoints, where Claude Code estimates context usage from character counts.